A compaction requested during a tool runner loop in the Anthropic Python SDK waits for the turn in progress. Any tool calls in that turn complete first, and a paused turn (`pause_turn`) is resumed and finished. Only then does the runner ask for a summary, put the API's compaction response in place of its message history, and carry on. If no further turn follows, it still compacts and then stops; if you asked before iterating, the very first request is the compaction. The method that schedules all this is `runner.compact_before_next_turn()`, which needs `betas=["compact-2026-09-04"]`.